**What changes how fast a Claude allowance is used**

Someone who attaches a big file, writes at length or keeps adding to an already long conversation is changing how much of their allowance Claude consumes. So is someone who picks a different model or effort level, has Claude use tools like web search or Research, or creates and uses artifacts. Tasks with several steps count too, including browsing websites, creating files and running code. All of these, together with the person's plan, are the factors that affect Claude usage limits.